The Fusion MCP server, which connects Claude to a live Autodesk Fusion session, uses a local-only connection. The server runs on the user's own machine. According to the Autodesk Fusion listing in the Claude marketplace, running it there keeps the user's design data private and secure.